The self-hosted runner received two git changes in Claude Code 2.1.283 (September 25, 2026). The git used by its lifecycle hooks was changed to skip a repository's Git LFS `pre-push` hook, to ignore a writable system `core.hooksPath`, and to not sign commits without `--configure-git`. Separately, the handling of `GIT_SSL_CAINFO` and `GIT_SSL_NO_VERIFY` under Anthropic-managed git was changed: the runner's own git always verifies Anthropic's git route, and warning lines say what applies where.